**Can I pass optional arguments by position in the Anthropic PHP SDK?**

No. The Anthropic PHP SDK uses PHP named parameters for optional arguments, and any parameter that has a default value must be set by name. You write the parameter's name, a colon and then the value. This Messages call to the Claude API names every argument, including the optional `requestOptions`:

```php
use Anthropic\Messages\Model;
use Anthropic\RequestOptions;

$result = $client->messages->create(
    maxTokens: 1024,
    messages: [['role' => 'user', 'content' => 'Hello, Claude']],
    model: Model::CLAUDE_OPUS_5_6,
    requestOptions: RequestOptions::with(maxRetries: 5),
);
```

The same style appears inside `RequestOptions::with(...)`, where `maxRetries: 5` is also given by name.